**Q: My MCP client got an authorization result back, but the state value is missing. Everything else looks fine. Keep it or toss it?**

Toss it. The Model Context Protocol (MCP) authorization specification, version 2026-07-28, says that MCP clients SHOULD use and verify state parameters in the OAuth authorization code flow. Verifying means comparing the state in the result with the original state that your client used for the flow. Clients SHOULD discard any result that does not include the state, which is your case, and equally any result whose state does not match the original. This is a SHOULD-level recommendation, and it is one of the specification's measures against open redirection, where attackers craft malicious redirect URIs to send users to phishing sites.